Starting an AI-generated meeting summary that is already enabled is done in the Zoom Meeting SDK for Windows with `StartSmartSummary()`, a method of `IMeetingStartSmartSummaryHandler`. The Zoom plugin's example in Anthropic's knowledge-work-plugins repository first checks `IsForRequest()`: false permits a direct start, while the example interprets true as a request from another user to start Smart Summary.

```cpp
if (handler->IsForRequest()) {
    // Request from another user to start
} else {
    // Can start directly
    handler->StartSmartSummary();
}
```

The handler pointer arrives through the state callback `onSmartSummaryStateEnabledButNotStarted`.